Amazon Bedrock is the platform for which Anthropic's docs point Claude prompt caching users to a second reference. AWS's prompt caching documentation is named for three topics: the per-model minimums, the failure behavior and the names of the usage fields. The referral stands alongside the general rule that a model's minimum cacheable prefix, the shortest prefix that gets cached, applies on every platform where that model is available.